**Q: Is there a programmatic version of Claude Code's `/context` for the TypeScript Agent SDK? I want to see what's filling the window.**

Use `getContextUsage(opts?)` on the `Query` object. It resolves with an `SDKControlGetContextUsageResponse` that breaks down the session's context window usage by category, skill and tool.

```typescript
const usage = await q.getContextUsage();
const brief = await q.getContextUsage({ detail: "summary" });
```

With the default `detail`, the response includes the data that `/context` displays in an interactive session. Those numbers are computed with token-counting API requests, and you won't see the requests in the message stream. The `detail` option takes `'summary'` or `'full'` and requires Agent SDK v0.3.257 or later.